**Checking whether Finaloop fits a business: four questions**

A business owner weighing the Finaloop plugin for Claude can compare its marketplace listing against four questions.

*Are the systems in use covered?* The listing says Finaloop connects 1,000+ sources and names Shopify, Amazon, Stripe, Meta, Google, banks, payroll and inventory among them. A shop that sells on Shopify and Amazon and advertises on Meta finds all three named. The stated aim is to run the business from a Claude conversation on accrual-grade accounting data, where accrual refers to booking income and costs when they are earned or incurred.

*Do the needed questions match?* The subjects offered as examples are sales and profits, blended ROAS (return on ad spend across channels), true SKU margin (margin per stock keeping unit, or individual product), cash runway (how long cash will last) and anomalies. An owner who wants recurring output can note that the listing also says dashboards can be built and reports scheduled in plain English.

*How accurate are the answers said to be?* Finaloop's listing claims each answer is reconciled to the penny, and it calls the results "numbers you can defend in a board meeting." That wording is the listing's own claim.

*What tools does the plugin include?* Nine are listed. Those whose names refer to companies, datasets and their contents are `list_my_companies`, `list_datasets`, `get_dataset_schema`, `get_sample_rows` and `get_distinct_values`. The names `get_fdql_syntax` and `execute_query` refer to syntax and to running a query. The last two are `open_transactions_requiring_input` and `open_integration_connection`.